# Design Review: A Writing Assistant on the Claude Messages API

**Proposed design.** Visitors open a web page and type any prompt without logging in. The server forwards the text straight to Claude through the Messages API. If a visitor has entered an email address, the server places it, unmodified, in the request's `metadata` object as an identifier. Nothing is recorded on the server.

The comments below compare this design with the safeguards Anthropic suggests for Claude API deployments.

**Comment 1: anonymous access.** Among the basic safeguards, Anthropic suggests considering a requirement that customers sign up for an account on your platform before they use Claude. It also says to ensure that customers understand the permitted uses. This design does neither. Please weigh adding sign-up, and explain to customers which uses are allowed.

**Comment 2: unhashed identifier.** Sending IDs to Anthropic through the API is optional, and it is worth keeping here because it lets Anthropic pinpoint violations more precisely. The problem is the raw value. Any ID you pass should be cryptographically hashed to help protect end users' privacy, so hash the identifier before it goes into `metadata`.

**Comment 3: no records.** With nothing stored, the team cannot locate a specific piece of violative content later. Store an ID linked with each API call so that such content can be found in your systems. This is also a basic safeguard.

**Comment 4: no screening of your own.** Prompts travel from the browser to Claude without any check in the application. An advanced safeguard addresses this: run a moderation API against all end-user prompts before they are sent to Claude, to ensure they are not harmful. The check belongs between receiving the text and making the Messages API call.